Automating code changes with large language models (LLMs) was hard at first, and inspiring results came only after figuring out how to combine LLMs with judges. Those results left many problems unsolved, though they showed the direction things were going. This was Spotify's experience in the pre-Claude "early GPT days," as Niklas Gustavsson described it when Boris Cherny asked on Office Hours about his first "fueled AGI moment."